# Questions and Answers: The RGB Buffer in a Zoom Raw Data Renderer

In the Zoom Video SDK's Raw Data Pipe, a Windows application converts YUV420 frames into an RGB buffer and draws that buffer. These answers follow the examples in the Windows Video SDK guide of the partner-built Zoom plugin in Anthropic's knowledge-work-plugins repository.

**Where does the buffer live?** The guide's `OptimizedRenderer` keeps it in the delegate, the object that receives frames:

```cpp
class OptimizedRenderer : public IZoomVideoSDKRawDataPipeDelegate {
    unsigned char* rgbBuffer = nullptr;
    int bufferWidth = 0;
    int bufferHeight = 0;
```

**When is it allocated?** In `onRawDataFrameReceived`, the class compares `GetStreamWidth()` and `GetStreamHeight()` with the stored dimensions. Only if either differs does it delete the old buffer and allocate `new unsigned char[w * h * 3]`.

**How does GDI learn the buffer's layout?** The guide's `RenderToWindow(rgbBuffer, width, height, hwnd)` function fills the `BITMAPINFOHEADER` within a `BITMAPINFO` named `bmi`:

```cpp
bmi.bmiHeader.biWidth = width;
bmi.bmiHeader.biHeight = -height;  // Negative for top-down
bmi.bmiHeader.biPlanes = 1;
bmi.bmiHeader.biBitCount = 24;
bmi.bmiHeader.biCompression = BI_RGB;
```

**Why is the height negated?** A negative `biHeight` marks the bitmap as top-down.

**Which call puts pixels on screen?** `StretchDIBits` does, with `DIB_RGB_COLORS` and `SRCCOPY` as its last two arguments. It reads the frame from `0, 0, width, height` and writes to `0, 0, rect.right, rect.bottom`, the full client rectangle that `GetClientRect` has just reported.

**What opens and closes the function?** It begins by calling `GetDC(hwnd)` to obtain `hdc`, and it ends by calling `ReleaseDC(hwnd, hdc)` after the drawing is done.